A skill in the Claude apps that you can use but can't edit may be one you installed by browsing and selecting Add, because skills obtained that way are view-only. Changing its behavior takes a separate copy: if the skill's menu offers Download, save the copy, make your modifications, and upload the result as your own skill. These bundles of instructions, scripts, and resources should come only from trusted sources. The place to browse and add them is the skills directory, at claude.ai/customize/skills.